**Q: Shared a Claude project chat yesterday, added more messages since. Link is stale. Fix? Also, how do I kill the link later?**

The link is a snapshot of the messages sent before you shared, and newer messages stay private until you add them. To bring it up to date, open the chat's "Share" menu and click "Update" next to "New messages since last shared."

When you want the link gone, unshare the chat:

1. Open the "Share" menu.
2. Click the visibility dropdown.
3. Switch the chat from "Shared" to "Private."

That change disables the direct link. These steps cover chats in classic Claude projects on Team and Enterprise plans.